A maintainer of an open-source charting library receives a Claude Code plugin from a stranger, along with a note: "Just run the test suite and see how well it does." She assumes that running tests is a harmless, read-only act.

The command she would use is `claude plugin eval`, available in Claude Code v2.1.269 or later, which runs a plugin against test cases and scores the results. Running it isn't passive inspection. It loads the target plugin's skills, hooks, and agents, and it runs the eval suite on her own machine, as her. Pointing the command at a plugin is the same trust decision as starting a session with `claude --plugin-dir`.

So the test for her is simple: if she wouldn't load this plugin with `claude --plugin-dir`, she shouldn't evaluate it either. Only plugins she already trusts belong as targets of `claude plugin eval`.